The entity-compliance skill of the corporate-legal plugin (`anthropics/claude-for-legal`) instructs Claude to offer a dashboard in report mode when the compliance tracker covers more than about 10 entities, or any time the user asks. The offer is shaped for this output: counts by filing status (overdue, due soon, filed, unknown), counts by good-standing state, and a sortable entity table showing jurisdiction, filing type and next due date.